**Welcome letter to a new teammate: where our agent's progress updates work**

Hi Dara,

You'll be maintaining the part of our agent that keeps users posted during long tool runs, so here is the compatibility picture.

Claude can return progress updates, which are `thinking` blocks containing text we can show the user. The feature is a beta named `thinking-display-updates-2026-08-18`. Before you change the `model` value, check it against the supported list:

- Fable: `claude-fable-5-2`, `claude-fable-5-1`, `claude-fable-5`
- Mythos: `claude-mythos-5-2`, `claude-mythos-5-1`
- Opus: `claude-opus-5-6`, `claude-opus-5-5`
- Sonnet: `claude-sonnet-5-6`, `claude-sonnet-5-5`

As for platforms, the status is beta everywhere it is offered: the Claude API, Amazon Bedrock (including bedrock-runtime), Claude Platform on AWS, Claude Models on Google Cloud in its Anthropic managed and Google managed forms, and Microsoft Foundry. Watch out for bedrock-runtime, where the beta name belongs in the request body, inside the `anthropic_beta` array.

With the Python SDK we call `client.beta.messages.create` and list two names in `betas`. One is the progress-update beta above. The other, `mid-conversation-system-clear-at-2026-08-21`, covers turn-scoped system messages. Those are system entries in `messages` with a `clear_at` field, and we use them to prompt Claude when it has gone quiet for several steps. The two names do different jobs, so don't drop one as a duplicate.

If you ever deploy somewhere that lacks turn-scoped system messages, the reminder mechanism isn't an option. In that case, write a request for regular updates into the system prompt.

Glad to have you here,
Marek